**Two 429s from the Claude API, both typed `rate_limit_error`. One cleared quickly, the other won't. Same error?**

Same status and type, but possibly different causes. The Claude API returns HTTP 429 with `rate_limit_error` both when you exceed a rate limit and when your organization reaches its usage tier's monthly spend cap. The spend-cap response has no `retry-after` header, and on the Messages API it carries a distinguishing code at `error.details.error_code`. Here is the `error` object with its message omitted:

```json
{
  "type": "rate_limit_error",
  "details": { "error_code": "enforced_spend_limit_reached" }
}
```

If your stubborn 429 shows `enforced_spend_limit_reached`, you hit the spend cap, and retrying fails until access resumes. Check that code instead of relying on the error type, which can't separate the two cases.